Prior prompt billed as a cache read, new tokens billed as a 5-minute cache write: that is how each request is costed when Anthropic reports what Claude models spend on coding tasks in its 482-problem SWE-bench Pro subset. The approach follows the metering applied to a customer's organization. Inputs to the calculation are the benchmark runs' own usage records, with a check against a customer ledger. Dollar figures quoted for that subset therefore assume prompt caching is in use.